A reliability engineer investigating a scrap event has two files open. The raw export writes the part as `4471B`, while the joined workbook says `PN-4471-B`. She has to decide which file to believe, both for the part and for the reading beside it.

The claude-for-manufacturing plugin's consolidated dataset contract splits the answer for any skill that reads both. On identity, meaning which part, work order, lot or asset, the dataset wins. Its keys are normalized and its mismatches classified, whereas a raw export's key is unnormalized by definition, so preferring it silently brings back the drift that `data-consolidate` just resolved. On the measured value, such as a sensor reading or an inspection measurement, the raw export wins, because it holds the value as recorded and that is why the skill opened it. She takes the part from the dataset and the reading from the export.